`user.message` is where you describe the work for a Claude Managed Agents (beta) agent that uses dynamic workflows, the feature that lets it run many agents in the background as a workflow run. The session is created the same way as for any other agent. The message can also ask for a run, in addition to whatever guidance the system prompt gives. The agent still determines whether and when to start one. Dynamic workflows require the `multiagent_20261001` type, which isn't available on Amazon Bedrock.